An IT administrator named Gareth distributes company-wide configuration to Windows laptops. Long ago he placed the policy file for Claude Code under the ProgramData folder, and after a round of updates he is checking whether that location still counts.

It no longer does. Claude Code 2.1.75 included a breaking change: it removed the deprecated Windows fallback location for managed settings, the configuration file that an administrator deploys to machines. The removed path was:

```
C:\ProgramData\ClaudeCode\managed-settings.json
```

The path to use instead is:

```
C:\Program Files\ClaudeCode\managed-settings.json
```

The file name, `managed-settings.json`, and the `ClaudeCode` folder name are the same in both paths. The difference is the parent directory, `Program Files` rather than `ProgramData`. Gareth needs to update his deployment so the file lands in the `Program Files` location on machines running 2.1.75 or later.